# Worked Example: Planning a Team Offsite with Research in Claude

Priya is on a Claude Team plan, one of the paid plans that include Research along with Pro, Max, and Enterprise. She works in Claude Desktop, although Claude on the web and Claude Mobile also support the feature. Web search is on, as Research requires, and her Google integrations are turned on.

She enables Research, the feature in which Claude runs multiple searches to investigate a question, and asks for help planning a team offsite. Claude doesn't appear to be researching, so she steers it with an explicit request:

```
Claude, please use the research tool to compare venue options for our team offsite.
```

Claude begins to research, but Priya notices that it isn't using the planning notes that her team keeps in Google Docs. The remedy is a prompt of the form "Pull relevant context from [relevant internal knowledge source]," so she fills in the bracket:

```
Pull relevant context from our offsite planning notes in Google Docs.
```

Within minutes she has a thorough answer, and she follows its citations to check the findings.

A colleague asks whether Research is counted differently from an ordinary chat. Priya explains that the same usage limits apply to both, but that research sessions can consume them faster, since Claude retrieves multiple sources and gives comprehensive responses. With the planning done, she clicks the blue indicator at the bottom of the chat window to disable Research.